**Removal, reset, and the off setting in Claude Tag**

Removal is the Claude Tag operation for two situations: retiring a Slack channel that used Claude, and discarding sessions or memory that nobody needs anymore. It has two neighbors with different jobs. A channel reset clears the channel's settings while its sessions and memory stay. A change to the channel's settings that turns Claude off is what keeps Claude out. The Claude Tag API is in beta and limited to Claude Enterprise organizations.